A developer at a furniture retailer has a help bot that looks up passages in product manuals and passes them to Claude. When a reply is wrong, she cannot tell whether the lookup fetched the wrong passages or the answer was written badly from good ones.

Her bot uses retrieval augmented generation (RAG), and the Claude Cookbook guide "Retrieval augmented generation" (published July 2, 2024, in Python) scores such a system with two separate functions. `evaluate_retrieval` measures only the retrieval step, reporting precision, recall, F1 and Mean Reciprocal Rank (MRR). `evaluate_end_to_end` measures whether the final generated answer is correct.

```python
avg_precision, avg_recall, avg_mrr, f1, precisions, recalls, mrrs = evaluate_retrieval(
    retrieve_base, eval_data, db
)
e2e_accuracy, e2e_results = evaluate_end_to_end(answer_query_base, db, eval_data)
```

Here `retrieve_base` and `answer_query_base` are the guide's baseline functions. Full evaluations can take a while and may hit rate limits, depending on usage tier.